**Can an assistant add and remove sending domains through the Mailtrap plugin? I believe it can, but I want the exact tool names.**

It can, and there are four sending-domain tools in total. The Mailtrap plugin, an MCP (Model Context Protocol) server listed in the Claude marketplace, provides these:

- `list-sending-domains`
- `get-sending-domain`
- `create-sending-domain`
- `delete-sending-domain`

Adding and removing correspond to `create-sending-domain` and `delete-sending-domain`. The other two are for reading: one lists sending domains and the other gets a single sending domain. Note the spelling when you refer to them, as the list tool uses the plural "domains" and the remaining three use the singular "domain".